Pre-review is an optional step in the Model Context Protocol (MCP) proposal process defined by SEP-3398, accepted 2026-10-14. A Working Group lead or a designated Core Maintainer can request it in order to discuss a proposal's direction, dependencies, and major concerns before investing in a complete SEP. What pre-review produces is guidance. It does not accept the proposal, and it does not reserve any scope in a specification release.